`tunnel.client.image` is the Helm key for a `tunnel-client` image that you rebuilt to trust a forward proxy's certificate authority (CA) in a Claude Enterprise MCP tunnel. Its counterpart for `tunnel-gateway` is `gateway.image`. Each key takes a `repository` and a `digest`, and both belong inside the `tunnel` and `gateway` keys already present in `values.yaml`. When you render the chart, confirm that the images carry your digests.

```yaml
tunnel:
  client:
    image:
      repository: registry.example.corp/tunnel-client
      digest: <digest>
gateway:
  image:
    repository: registry.example.corp/tunnel-gateway
    digest: <digest>
```